An IT procurement officer at a manufacturer buys software through the cloud vendors his company already uses. One division runs on Amazon's cloud, another on Google's and a third on Microsoft's. The engineers have asked for Claude Fable 5.2, and he must find out where it is offered.

Anthropic lists five places for Claude Fable 5.2: the Claude API, Claude Platform on AWS, Amazon Bedrock, Google Cloud, and Microsoft Foundry. The Amazon division has two options, since Claude Platform on AWS and Amazon Bedrock are listed separately. The Google division can use Google Cloud, and the Microsoft division can use Microsoft Foundry. One platform difference is worth passing to the engineers: computer use with Fable 5.2 requires switching to the `computer_toolset_20260801` toolset, which Amazon Bedrock doesn't need.